Offer the tool, read the call, return the answer: those are the stages of using a Java class as a Claude tool, and the Anthropic Java SDK's beta message types have one method for each. The offer is made while the request is built, through `MessageCreateParams.Builder.addTool(Class<T>)`. When a response asks for the tool, its parameters arrive in JSON form and become a typed object through `BetaToolUseBlock.input(Class<T>)`. Once the application has run the tool, the outcome goes back to Claude through `BetaToolResultBlockParam.Builder.contentAsJson(Object)`.